Typing protected health information (PHI) into the Claude Console interface is not covered usage, even though an admin may have used Console settings to set up the organization's coverage. The same lack of coverage applies to PHI handled in Claude Code or on a consumer plan (Claude Free, Pro, Max, or Ultra). All three are Anthropic products that sit outside HIPAA readiness for the Claude API, the arrangement that requires a signed Business Associate Agreement (BAA) and a HIPAA-enabled organization.